"Building with Claude on Google Cloud" was a session on the program of Code w/ Claude 2026 San Francisco, Anthropic's developer conference. Its speaker was Ivan Nardini of Google Cloud. The session ran for half an hour on May 6, 2026, starting at 04:05PM and ending at 04:35PM, in San Francisco, USA. A recording of the session is offered for replay.